`escalated=true` marks a `record_decision` call that follows human review in the Claude Cookbook fraud-review agent (Claude Managed Agents with MongoDB Atlas). After the agent calls `escalate`, it receives the human's decision. The system prompt tells it to record that decision with `escalated=true` and with `recommended_decision` set to what it had recommended earlier. The host-side Python handler, which runs in the application's process, derives the `reviewed_by` value from the flag: "human" when it is true and "agent" otherwise.

```python
reviewed_by="human" if inp.get("escalated") else "agent",
```